`list_identities`, `save_identity_preference` and `list_members` are the identity and member tools of the La Growth Machine extension for Claude. The first two concern identities and the third concerns members. La Growth Machine (LGM) is a multichannel sales outreach platform, and its Claude marketplace listing includes all three names among the extension's tools.